To see which calls touched Claude's uploaded instruction folders, a ski-rental booking service wrapped each one in its own logging function. A contractor's script skipped the wrapper, and those calls left no trace in the homemade log. The service runs on Claude Platform on AWS.

The folders are Agent Skills, and the calls that create and manage them are Skills API requests. On Claude Platform on AWS, the way to audit those requests is through the cloud provider's logs: turn on AWS CloudTrail data events. This is something the team has to enable, so the developer's task is to switch on data events in CloudTrail instead of extending the wrapper. The setting is specific to AWS. Claude Models on Google Cloud (Anthropic managed) uses a different one, Data Access logs in Cloud Audit Logs.